**Instructions that appear only when Claude works in a folder**

Guidance placed in a folder below your working directory is absent from Claude's context when a Claude Code session begins. It arrives the moment Claude touches some other file in that folder by reading, writing, or editing it. A Bash command that counts as a read has the same effect, for example running `head` or `cat` against a single file there. This deferred loading applies to subdirectory `CLAUDE.md` and `CLAUDE.local.md` files.